When traffic or behavior looks suspicious, an automated response could revoke credentials, terminate sessions, adjust access controls dynamically for a user or resource, or quarantine and isolate at the network or system level. Identity-based isolation and short-lived-credential infrastructure is the means through which each of these actions is carried out. Anthropic's Zero Trust for AI agents guide names them as possible response actions of Agentic SOAR, its term for Security Orchestration, Automation, and Response with adaptive capabilities.